Seeing `failed` in the `result` field of `span.outcome_evaluation_end` is a reason to compare the two halves of the `user.define_outcome` event. In Claude Managed Agents (beta), that event holds a `description` (the task) and a `rubric` (the criteria that the grader scores). `failed` indicates that the rubric fundamentally doesn't match the task, for example because the `description` and the `rubric` contradict each other. The session goes `idle` after this result.